**Q: I'm just getting started and found very old sample code. When did the Messages API become a stable part of the Anthropic Python SDK?**

The Messages API became generally available in version 0.16.0 of the Anthropic Python SDK, released on 2024-02-13. The messages endpoint itself had first been added, with streaming helpers, in version 0.8.0 on 2023-12-19, so samples from the two months in between were written before general availability. Version 0.16.0 brought one more change for messages: it allowed a message response to be passed in request params. Sample code that does this assumes 0.16.0 or a later release.